**A dataset link that is not a page at all**

On a transit-data explorer, an analyst asks Claude to look at a timetable download. The URL serves a ZIP file, and the result is a `content_too_large` error even though no PDF is involved.

Claude's web fetch tool can encounter content that is neither text, HTML nor PDF. For such content the Claude API estimates whether it fits in the remaining context window, and when it appears not to fit, the `web_fetch_tool_result` can be that error.

The check is skipped for fetches made from dynamic filtering, in which Claude writes and runs code that filters fetched content before it reaches the context. Dynamic filtering needs `web_fetch_20260209` or later and a Claude 4.6 or later model, or Claude Mythos Preview. Microsoft Foundry deployments hosted on Azure lack it.

```json
{"type": "web_fetch_20260318", "name": "web_fetch"}
```